**When to start running browser actions during streaming**

An application that streams Claude's reply should hold off on executing browser actions until the whole assistant turn has ended, and only then run the turn's calls as a batch. This applies to the browser use tool on the Claude API. During the stream, the parameters of a call such as `navigate` show up whole instead of being split into pieces. The carrier of those parameters is a single `input_json_delta` per member call.